**A status filter that is refused as an invalid request**

An internal tool at a travel agency has listed the organization's user profiles through the Claude API for some time. Oluwaseun, who maintains it, adds a dropdown to show only banned profiles, and each request from that dropdown comes back with `invalid_request_error`. The spelling of the value `banned` is correct.

The thing to check is the `anthropic-beta` header that the tool sends. On the beta List User Profiles endpoint, `GET /v1/user_profiles`, the `enforcement_status[]` query parameter, which filters profiles by their `enforcement_status`, is rejected with `invalid_request_error` under the `user-profiles-2026-09-04` beta header and under earlier ones.

Oluwaseun finds `user-profiles-2026-09-04` in the tool's HTTP client configuration. As long as requests go out under that header or an older one, the filter cannot be used, so the header setting is what he has to change before the dropdown can work.